# Glossary: four terms for Claude's computer use tool

The computer use tool lets Claude operate a desktop through screenshots, mouse and keyboard. The definitions below apply to the `computer_toolset_20260801` version on the Claude Messages API.

**Toolset entry.** This is the single object that turns the feature on. It goes in the request's `tools` array, and a request that uses it is sent without any beta header:

```json
{"type": "computer_toolset_20260801"}
```

Claude Opus 4.7, Claude Opus 4.6, Claude Sonnet 4.6 and Claude Opus 4.5 are an exception: they offer computer use only through `computer_20251124`, which does require a beta header.

**Member tool.** Each individual desktop action, such as `screenshot`, `left_click` or `type`, is a member of the toolset. When a model such as `claude-opus-5-6` decides to act on the desktop, its response ends with a `stop_reason` of `tool_use`. The response holds at least one `tool_use` block, in which `name` identifies the member and `toolset_name` has the value `"computer"`.

**Batch action.** A response with several member calls is a batch action. Claude has planned a brief sequence, for instance a click, some typing and a screenshot, and delivered it all at once. On the wire it looks just like parallel tool use. The handling differs: the application executes the blocks one after another, in order, and never concurrently.

**Agent loop.** This term covers the exchange that repeats with no user input. The application carries out the requested calls and sends the results back. Claude studies them and either asks for more actions, again with a `stop_reason` of `tool_use`, or concludes that the task is finished and answers the user in text. That text response is where the loop ends.